**`usage.output_tokens_details.thinking_tokens` after a model switch**

`usage.output_tokens_details.thinking_tokens` in a Claude API response reports the share of output tokens that went to thinking. It is the number to watch when costs rise after a move to a Claude 5 or later model. Those models think by default, and thinking is billed as output, so code written for a model with thinking off by default now pays for it. Lower effort and compare the value before and after. In Python, with `response` as the parsed JSON body:

```python
print(response["usage"]["output_tokens_details"]["thinking_tokens"])
```